**Q: One of our `managedMcpServers` entries began showing a configuration error after Claude Desktop updated. The URL loads fine in my browser, though it forwards to another address. What happened?**

The forwarding is the cause. Claude Desktop v2.9939.2 (2026-09-24) changed managed MCP server connections in third-party (3P) deployments to no longer follow HTTP redirects. This covered both `managedMcpServers` entries and MCP servers that come from organization plugins. A server whose URL redirects reports a configuration error instead of connecting. To fix it, find the address where the redirect ends and give that final address as the server's URL. Check the MCP server URLs in your organization's plugins for redirects too.